**Q: I'm new to memory in Claude Code. Can Claude tell an old note from a recent one, and can I choose where the automatic notes are stored?**

Two releases in March 2026 addressed those points.

Claude Code 2.1.75 (March 13, 2026) added last-modified timestamps to memory files. The purpose was to help Claude reason about which memories are fresh and which are stale.

One day earlier, Claude Code 2.1.74 (March 12, 2026) added a setting named `autoMemoryDirectory`. It configures a custom directory for auto-memory storage, so it is the setting to use when you want those files kept in a location you pick. You need 2.1.74 or later for the setting and 2.1.75 or later for the timestamps.